**Q: Beyond managing users, what extra Admin API areas does being on Claude Enterprise open up? Any fine print?**

Several endpoint families work for Claude Enterprise (claude.ai) organizations and are closed to Claude Console (Claude Platform) organizations:

- Spend limits
- Plugins
- Project tags, in beta
- Claude Tag, in beta
- Claude Academy enrollments

The fine print has two parts. Project tags and Claude Tag carry beta status. Claude Academy enrollments have an exception within Claude Enterprise itself: an organization with HIPAA readiness enabled can't use those endpoints. All of these share the Admin API base URL, `https://api.anthropic.com/v1/organizations/`, so the address alone won't tell you whether your organization type has access.